**Corrected input, a clarifying question, or an explanation**

These are the three responses available to Claude, for example `claude-opus-5-6` running a calendar agent, once a tool call has gone wrong. It may fix the arguments and retry, ask the user what was intended, or describe the limit that blocked the request. Claude responds according to what the application returns through the Claude API: the error text together with a failure marker. Both arrive in the `tool_result` block for that call, and the marker is the `is_error` flag.